**Why Claude Code may name a git config file that doesn't apply to your repository**

You might have an `includeIf` directive whose condition doesn't match the repository you're working in, and still see the included file cited when Claude Code declines to upload that repository for a cloud session or an ultrareview of a branch. Files brought into your git configuration by `include` or `includeIf` can be named whether or not the condition holds for this repository. The message that does this is the "Not uploading this working tree" refusal, raised for `core.ignoreCase`, `core.attributesFile` or `attr.tree`.